The `usage` object on a Claude Managed Agents `dream` resource reports the tokens consumed by the job, which reorganizes an agent's memory store and is in research preview on the Claude API. It has four counters, `input_tokens`, `output_tokens`, `cache_read_input_tokens` and `cache_creation_input_tokens`, each 0 at creation. The same resource echoes `inputs` and `instructions`. It returns `model` as an object with an `id`, even though the request supplied a plain string.

```json
{
  "model": { "id": "claude-opus-5-6" },
  "usage": {
    "input_tokens": 0,
    "output_tokens": 0,
    "cache_read_input_tokens": 0,
    "cache_creation_input_tokens": 0
  }
}
```